**Q: One of my MCP servers seems to have dropped mid-conversation. How can I check, and can I bring it back from code?**

`ClaudeSDKClient`, the Python Agent SDK (`claude-agent-sdk`) class for multi-turn sessions, has a method for each job. `get_mcp_status()` reports on every configured MCP (Model Context Protocol) server and returns an `McpStatusResponse`. `reconnect_mcp_server(server_name)` makes another connection attempt to a server that either failed or got disconnected; it takes the server's name as a string and returns `None`.

```python
status = await client.get_mcp_status()
print(status)

await client.reconnect_mcp_server("my-server")
```

Run this in an async function where `client` is your `ClaudeSDKClient`, and replace `"my-server"` with the name of your own server.